**Q: The .tf file never gets committed, so can the token live there?**

*I keep my provider file out of version control. That should make it safe to paste an Anthropic token into the provider block, right?*

Keeping the file out of your repository doesn't cover the real exposure. Whatever you write in the Anthropic Terraform provider block is also copied into plan files, so the key or token would travel with every saved plan. Leave keys and tokens out of the block entirely. For the Claude API, use `ant auth login` when you run Terraform at a terminal and Workload Identity Federation in pipelines. If the configuration must always use one credential, set `profile` in the provider block to a profile's name, which also makes the block ignore other credentials in the environment.